**Q: I'm new to managing Claude Desktop. My allowlist has a broad wildcard, but there's one remote MCP server under it that I don't want plugins using. How do I carve it out?**

Use `deniedPluginMcpServers`, shown in the app as "Blocked plugin MCP servers." This managed-configuration key of Claude Desktop on 3P (third-party deployments) is an array of objects and has been available since version 2.16120.0. It lists URL patterns of remote MCP servers that plugins cannot connect, even if `allowedPluginMcpServers` allows them.

```json
{
  "allowedPluginMcpServers": [{"serverUrl": "https://*.example.com/*"}],
  "deniedPluginMcpServers": [{"serverUrl": "https://test.example.com/*"}]
}
```

The block list does not affect servers in `managedMcpServers` or servers from the device's org-plugins directory. Claude Code managed settings usually win over both keys without `parentSettingsBehavior: merge`.